The `data-consolidate` skill in Claude for Manufacturing feeds `quote-build`, `daily-production-report` and every reporting skill in the plugin. Those skills read the dataset it produces rather than the raw sources, so if the join is wrong, they are wrong in ways that are hard to debug. The skill describes its own metric as "Enabling only": it does not move a plant number by itself, and it is measured by whether downstream skills can run.